**Making sure tool calls carry a certificate**

Tool calls from Claude Desktop on 3P arrive with no certificate at any remote MCP server that lets a connection through without one. A server that wants the certificate should therefore turn away connections that lack it, either by rejecting the TLS handshake or by replying with HTTP 403. The certificate that Claude Desktop offers comes from the operating system's certificate store, and the app picks the first one that matches. This arrangement is called mutual TLS, or TLS client certificate authentication, and it applies to remote entries in `managedMcpServers`.